The SDK's session tool runner and the reference custom tool loop are two ways to build a Claude Managed Agents client that answers custom tool calls for real users. The runner, found in Python, TypeScript and Go, suits clients where no call needs approval. The reference loop, written for Python and TypeScript, is where to start when tools use the `auto` or `always_ask` permission policy, when calls outlast the runner's 325 seconds, or when the client is in another language. Sessions that start workflow runs need a loop that follows runs.